**Fetching the content of a skill version in TypeScript**

Obtaining what a skill version contains means a GET request to the version's URL with /content appended, and the result is a `Response`. Code written against the non-beta `client.skills.versions` resource of the Anthropic TypeScript SDK finds no download method there, so this request goes through the beta namespace. The call is `client.beta.skills.versions.download`, and it receives the version (not the skill's ID) ahead of the request parameters, written `params`, on the SDK client `client`.

```ts
// GET /v1/skills/{skill_id}/versions/{version}/content
client.beta.skills.versions.download(version, { ...params });
```